**`compact_20260112`: messages to keep for running calls**

`compact_20260112` compacts a Claude Messages API conversation at a token threshold, and normally you can drop the messages before its `compaction` block. Async tools add an exception. A call is still running at the block if its latest result before the block has `status: "running"`. In that case, keep the messages even after the call ends. The call then accepts its later results as usual, with or without a summary in the block. Without those messages, a request with a later result of the call returns a 400 error.